The California plausibility bands in Anthropic's legal-clinic plugin are rough ranges used to flag unlikely due dates. They put the answer to a complaint that is not an unlawful detainer (non-UD) at about 30 days after service, citing CCP § 412.20 / § 430.40 with an instruction to confirm. A demurrer or motion to dismiss, which is filed in lieu of an answer, has the same range of about 30 days after service, under CCP § 430.40.